Dmitri writes Terraform for a game studio, where a variable supplies the names of the in-house tools whose links an agent may follow. For one environment the variable comes out empty, because he wants no in-house tool's links followed there, and that list is rejected.

The list in question is `web_fetch.url_sources.client_tool_results.only.tools` in the Anthropic Terraform provider's `anthropic_beta_agent` resource. It names the tools whose results contribute URLs that the web_fetch tool may fetch. It must have between 1 and 128 entries, and each entry must have a different name. An empty list falls below that range and is rejected, so allowing no tool's results is expressed with "none".

```terraform
# one tool's results contribute
client_tool_results = {
  only = { tools = [{ name = "patch_notes" }] }
}

# no tool's results contribute
client_tool_results = { none = {} }
```

Dmitri uses the second form for that environment.